**I think I found a security bug in Anthropic's Claude for Financial Advisors plugin. Should I just open an issue on the GitHub repo?**

Please don't. The security policy in SECURITY.md of anthropics/claude-for-financial-advisors, a repository that Anthropic maintains, asks anyone who finds a security issue in the plugin to report it responsibly and not to open a public GitHub issue. The reporting channel it names is Anthropic's security program on HackerOne, where validated vulnerabilities go in through a submission form. The plugin in question is the set of ready-to-run workflows for Claude Cowork that Anthropic provides for financial advisors, and a flaw in it belongs in that HackerOne form and off the public issue tracker.